A hobbyist programmer counts ad-related browser entries by filtering for Anthropic's own domains. He suspects that the filter misses some.

It does, because several Marketing cookies used on Anthropic websites live on other companies' domains. Twitter's `guest_id`, `guest_id_ads`, `guest_id_marketing` and `personalization_id` are on .twitter.com and last 348 days. Twitter's `muc` and `muc_ads` are on .t.co and last 400 days. Microsoft's `MUID` is on bing.com and lasts 390 days.

His filter would catch Microsoft's other three, set on claude.ai and claude.com: `_uetsid` (1 day), `_uetvid` (390 days) and `_uetmsclkid` (90 days).

All of them serve targeted marketing and are not necessary to deliver Anthropic's Services. Enabling global privacy controls in his browser is one way for him to control how and when his personal data is shared or used.